# Code review: a file-guarding agent on the Claude Agent SDK for TypeScript

The pull request registers a `PreToolUse` hook, a callback that checks a tool call before it runs, and targets SDK version 0.3.321.

```typescript
const hookConfig = {
  PreToolUse: [{ hooks: [checkPath] }],
};
```

**Comment 1: decide what happens when `checkPath` fails.** If this guard throws, the action should not go ahead. Version 0.3.317 added `onFailure` to hook matchers. With the value `"block"`, a hook that throws or returns invalid output blocks the action:

```typescript
const hookConfig = {
  PreToolUse: [{ hooks: [checkPath], onFailure: "block" }],
};
```

That release also added a warning message in the stream when a hook callback fails, so please log it.

**Comment 2: resumed sessions.** This app uses `resume`. On the bundled Claude Code binary, version 0.3.321 improved `resume` and `continue` by reading `initialize` during boot. Start-up work is therefore less likely to run before our hooks are registered. That is a lower likelihood and not a guarantee.

**Comment 3: the reference folder.** The agent runs with `blockReadsOutsideWorkingDirectories` and needs to read one outside folder. `permissions.blockReadsExemptPaths`, added to the `Settings` type in 0.3.316, lists paths that this block lets through without turning them into working directories. The setting is read only from `--settings` and from settings the host sends, so move it into the settings this app sends.

**Comment 4: dead code.** Delete the branch that handles `file_unchanged`. Version 0.3.317 removed that variant of `FileReadOutput` from `sdk-tools.d.ts`, and a repeated Read returns the file content. Where the host calls `readFile()` for utf-8 text, check `lossy`, added in the same version: it is `true` when decoding replaced bytes that are not valid UTF-8.